**The context window stop reason in a Claude Sonnet 5.6 migration**

The context window stop reason needs handling when code moves from Claude Sonnet 4 to Claude Sonnet 5.6, and no other starting model lists that step. Claude Sonnet 4 is likewise alone in having to update the text editor and code execution tools. Computer use works differently. Any migration to Claude Sonnet 5.6, from any of the seven starting models, moves to the computer use toolset if it relies on an earlier version of that tool.